**What does a custom `git` wrapper need to allow on a self-hosted runner?**

*Question:* We put our own wrapper script in front of `git` on Claude Code self-hosted runners. It allows a short list of subcommands and scrubs the environment. Anything to adjust for 2.1.348?

*Answer:* Yes, and it was marked as breaking. Claude Code 2.1.348 (December 15, 2026) changed what git reads without workspace trust need from your own `git` wrapper. The wrapper must allow `--exec-path`, `rev-parse` and `config`. It must also pass on `PATH` and the `GIT_*` variables. Since yours filters subcommands and scrubs the environment, add those three to the allowed list and exempt `PATH` and `GIT_*` from the scrubbing.